Animating a logo, mark, render, or product still is the job the Krea plugin for Claude assigns to krea-motion, and so are reveal films and loops for the web and PDP. The scope stops at product, brand, and marketing motion. When the request is for anime, character animation, or narrative animation, the skill's description says it does not apply and directs the user to krea-generate.